Consider an eval set for a Claude app in which some inputs are labeled positive and others negative. One overall pass-rate would merge two different mistakes, missing a positive and wrongly flagging a negative, into a single figure. Grading on such a dataset should keep them apart. Classification tasks already have a fitting set of metrics for this purpose, the ones derived from the confusion matrix.